A filter parameter and `group_by[]` can share one request to `/v1/organizations/usage_report/messages`. The filter limits which usage enters the report, and the grouping splits what remains:

```text
inference_geos[]=us&group_by[]=model&bucket_width=1d
```

Here the report keeps only the `us` data residency geo and divides the daily results by model. This applies to the usage endpoint of Claude Platform's legacy Usage and Cost API, which Claude Console organizations call with Admin API credentials.